**Q: Experienced Terraform user here. In the Anthropic provider's Claude Tag channel data source, it looks like the two default levels under the sources have no fields at all. Am I reading that correctly?**

You are. In `anthropic_beta_claude_tag_slack_channel`, part of the public beta `anthropics/anthropic` provider, `sources` names the settings level that each setting comes from. Under `sources.guest_policy` and `sources.instructions`, the `default` and `slack_default` levels list no attributes of their own.

The other four levels do carry identifiers. `slack_channel` and `slack_parent_channel` each hold a `slack_channel_id` starting with `slch_`, for the channel and the parent channel respectively. `slack_workspace` holds a `slack_workspace_id` starting with `slws_`. `slack_grid_channel` holds a `slack` block with Slack's own `channel_id` and `workspace_id`.